A paving contractor sees a road maintenance solicitation that looks familiar. He passed on something like it last year but cannot remember why, so he spends another evening working it out.

The go/no-go reference of the grant-rfp-writer skill in Anthropic's Small Business plugin says to record every no-bid, meaning a decision not to respond, in the pipeline along with its reason. Solicitations recur, and with the reason on file, next year's decision takes ninety seconds instead of an evening.

It also says to revisit a no-bid when the reason changes, because past performance grows, certifications get issued and bonding capacity rises. If the contractor had noted that his bonding fell short, he could check whether it now meets the stated amount. The reference says a no-bid list reviewed once a year turns into a target list, and calls that the most useful thing the skill produces over time.